Eleven tools, grouped here by name, make up one Claude marketplace plugin for bills and payments. Three names contain "payments": `melio_payments_pay`, `melio_payments_pay_batch` and `melio_payments_review`. Two contain "bills": `melio_bills_manage` and `melio_bills_upload`. Two contain "ap": `melio_ap_query` and `melio_ap_show`. The remaining four are `melio_delivery_methods_manage`, `melio_knowledge_base`, `melio_organizations` and `melio_vendors_manage`. The plugin that provides all of them to Claude is Melio.